Priya runs the deployment pipelines at a logistics company. Jobs in one workspace stopped authenticating with their external identity tokens overnight, while other workspaces kept working, and she suspects that somebody changed a setting.

The Claude Compliance API activity feed can confirm whether an OIDC federation rule was switched off there. A federation rule lets tokens from an external identity provider authenticate as a service account, a user or an OAuth app. When a rule is disabled for a workspace, the feed records `platform_federation_rule_workspace_removed`, a `PlatformFederationRuleWorkspaceRemoved` object.

```
GET /v1/compliance/activities?activity_types[]=platform_federation_rule_workspace_removed
```

Each result carries `federation_rule_id`, naming the rule, and `workspace_id`, the tagged ID of the workspace the rule was disabled for. Priya compares `workspace_id` with her failing workspace. A page can hold fewer than `limit` activities while `has_more` is `true`, so she keeps paging until `has_more` is `false`.